**Which API should I build on to get reasoning between tool calls on Microsoft Foundry or Google-managed Google Cloud?**

Use the Messages API. It is the only API listed with support for interleaved thinking, the name for Claude's reasoning between tool calls, on three platforms: Claude Models on Google Cloud (Google managed), Microsoft Foundry (hosted on Anthropic) and Microsoft Foundry (hosted on Azure). Managed Agents is not listed for the feature on any of those three. It does appear for the Claude API, Claude Platform on AWS and Claude Models on Google Cloud (Anthropic managed), so check which Google Cloud variant you're on.